**Protection against authorization server mix-up attacks in Claude Code**

An authorization server mix-up attack shows up as the wrong issuer arriving in the redirect that follows the browser step of an OAuth sign-in. For that reason, Claude Code doesn't exchange the authorization code when the redirect's `iss` value differs from the issuer in the MCP server's OAuth metadata, and the sign-in fails. You see the result in the `/mcp` server menu as the error beginning `Issuer mismatch in authorization response (RFC 9207)`.